**Q: We pinned the dated ID `claude-opus-4-5-20251101` on purpose. Does pinning keep us clear of the Opus 4.5 deprecation?**

It doesn't. That string is the full ID of Claude Opus 4.5, and `claude-opus-4-5` is the alias for the same model. The model is deprecated, meaning it is retiring soon, and its retirement date is 2027-01-22. Code that uses either string should move to the suggested replacement, Claude Opus 5.6.

```python
# MODEL = "claude-opus-4-5"   # deprecated, retires 2027-01-22
MODEL = "claude-opus-5-6"
```

January 22, 2027 is the date for the Claude API, Claude Platform on AWS, Claude Models on Google Cloud (Anthropic managed) and Microsoft Foundry. If you call the model through Amazon Bedrock or Claude Models on Google Cloud (Google managed), those platforms set their own schedules.